**What's the element type of `Configs` in the C# SDK for Claude Managed Agents? I can't pass a dictionary like my Python colleague does.**

It's a union. `Configs` (`configs` outside C# and Go) is the array in the agent toolset that disables or adjusts individual built-in tools. The SDKs model each entry as a union with one member for every built-in tool: `bash`, `read`, `write`, `edit`, `glob`, `grep`, `web_fetch` and `web_search`. The discriminator is `Type` in C# and Go, and `type` elsewhere.

When an SDK expects typed values instead of plain dictionaries or hashes, the array's element type is that union, so you build each entry from the member type of the tool you're configuring. Managed Agents is in beta and requires the `managed-agents-2026-04-01` header.